**Troubleshooting genomic data analysis in Claude**

**Problem: I can't see how to give Claude my expression data.**
There are two ways to attach files. The (+) button in the chat bar opens a file browser, and files can also be dragged and dropped into the chat box area.

**Problem: The connector for a research database isn't available to me.**
Connectors are what give Claude access to research databases. Some of them are only available using Claude for Desktop, so check there. The available options include tools from trusted partners built for Model Context Protocol, and you can also add a custom connector.

**Problem: I asked for everything at once and the analysis didn't concentrate on what interests me.**
Split the work into stages. Begin with exploratory data analysis and visualization, look over the patterns, and only then ask Claude to dig into particular pathways. Each review acts as a checkpoint where you can redirect the analysis toward the most interesting findings. After a first pass on liver samples, for instance, you might narrow the next request to extracellular matrix remodeling.

**Problem: I don't know whether the statistics suit my data.**
Ask Claude to expose its methods with either of these requests:

```
show me the code
```

```
explain your analytical approach
```

The answer lets you verify that the statistical methods are appropriate for your data type. It also builds confidence in the results and gives you what you need to explain the analysis to reviewers.